**My cleanup job pages me whenever a retried user profile delete on Claude Platform returns 404. Is that actually a failure?**

In that sequence it's a success. When `DELETE /v1/user_profiles/{id}` returns a server error, retrying is the right response, but the first attempt may already have removed the profile. Once a user profile is deleted, the user profile endpoints answer `404` for its ID, so a `404` on the retry tells you the first delete went through. Change the job to mark the profile as deleted in two cases: a response with `"type": "user_profile_deleted"`, or a `404` on a retry that followed a server error. Then make sure your application no longer sends that ID on inference requests.